After a key leak in a self-hosted Claude Managed Agents deployment that uses workload authorization grants (beta, JWTs exchanged for per-agent OAuth tokens), the leaked key stays usable until all authorization servers have dropped it. The exposure isn't confined to one agent, since the holder can produce grants in any agent's name. The secret in question is the deployment's signing key.